Must fix, should fix and nice to fix are the meanings of the three severity levels, critical, major and minor, used by a sample code review agent for Claude Code plugins. Its review opens with a summary of 2-3 sentences, lists issues by severity, adds positive observations and finishes with an overall assessment, and every finding carries a file name and line numbers. That output format is specified for `code-quality-reviewer` in the plugin-dev AI-Assisted Agent Generation Template.